**A kiosk screen that cuts off the last sentence**

Each exhibit description on a museum's touch kiosk fits 300 characters, and anything longer is clipped. Claude Opus 5.6 writes the descriptions, and it can run slightly past a word or character limit. This cap is strict, which is the only case for adding the following to the system prompt:

```text
When you're given a maximum word or character count, by the user or in these instructions, aim for about 70% of it, because your replies come out longer than you estimate. When you edit the user's own text or write a piece for a form or application, stay just under the limit instead. A limit given with one request covers only that reply, and one set for the whole conversation holds for later replies until the user asks for something longer. Go over a limit rather than leave out safety information.
```

Anthropic's testing found that nearly all replies then stayed within the limit, with most landing about 20 percent below it. One exception remains: Claude Opus 5.6 can still exceed the limit to include safety information, so the kiosk code should handle an occasional long reply.